**Production `.env` for a Zoom Team Chat bot**

The production `.env` in the chatbot setup example of the partner-built Zoom plugin (Anthropic's knowledge-work-plugins repository) holds seven environment variables for a deployed Zoom Team Chat bot. Five are Zoom values, with `ZOOM_BOT_JID` set to the production Bot JID. The other two set the port to 4000 and the Node environment to production.

```bash
# Production .env
ZOOM_CLIENT_ID=your_production_client_id
ZOOM_CLIENT_SECRET=your_production_client_secret
ZOOM_BOT_JID=v1abc123xyz@xmpp.zoom.us  # Production Bot JID
ZOOM_VERIFICATION_TOKEN=your_production_token
ZOOM_ACCOUNT_ID=your_account_id

PORT=4000
NODE_ENV=production
```